**MCP server access when a limited network says nothing about it**

An environment created with `"type": "limited"` networking through the Claude API's beta `POST /v1/environments` endpoint does not get extra outbound access to the agent's configured MCP server endpoints unless the request asks for it. Leaving the setting out yields the default of `false`, and the returned environment states that explicitly in `config.networking`. To permit those endpoints beyond `allowed_hosts`, the request sets `allow_mcp_servers` to `true`.